# Briefing: Anthropic's Sheets, Whiteboards and Interactive Connectors announcement

**What was announced.** Anthropic's article "More ways to work with Claude: Sheets, Whiteboards, and Interactive Connectors" introduced three new types of artifact, the work products Claude builds with a team: Claude Sheets, Claude Whiteboards and Claude Data. It also announced an upgrade to interactive connectors and said that Claude Meetings was coming soon.

**The stated reason.** Anthropic pointed to Claude Code, with which engineers went from manually coding line by line to describing ideas and reviewing what Claude built. The company said its goal was to bring that change to every team.

**Spreadsheets.** In Claude Sheets, a team builds spreadsheets together with Claude. They can organize data collaboratively, create and edit formulas, and work across multiple tabs.

**Dashboards and data stories.** Claude Data is the new name for Dashboards. It connects to tools like Snowflake and Salesforce and creates dashboards, visual data stories or narrated short videos. It can use definitions that a company's data team certifies, a capability that the announcement marked as beta.

**Embedded apps.** Connectors link Claude to the tools a team uses. With the upgrade to interactive connectors, which took effect on the day of the announcement, partners can embed their apps directly in Claude. A user can then work in Adobe, Atlassian and others without switching tabs.

**Still to come.** Claude Meetings was described as coming soon and not as part of that day's release. Anthropic said it will let a user add Claude to a call, where Claude will take notes and update the documents that the team is working on during the conversation.